An on-call engineer, Rafael, finds that his team's role lookup job logs only "400" when it fails. The number alone does not tell him which problem occurred, so he wants the log to say more.

The job calls the Get RBAC Role endpoint of the Claude API (`GET /v1/organizations/rbac_roles/{rbac_role_id}`, for Claude Enterprise organizations only). That endpoint puts its specific error code in the response body, at `error.details.error_code`. The listed values are `organization_type_not_supported` and `parent_organization_required`, both with status 400, and `rbac_role_not_found` with status 404. Rafael adds that field to the log line next to the status.

He also keeps a fallback branch. Like any method of the Claude API, Get RBAC Role can return the general HTTP errors too, so the three named codes are not the only failures his job may meet.